**Q: Am I right that T. Rowe Price's Claude rollout covers both investment staff and developers, with different products for each?**

Yes. As of the September 10, 2026 announcement by T. Rowe Price and Anthropic, two groups at the global investment management firm were using Anthropic's products. Portfolio managers and analysts were working with Claude and Claude Cowork on fundamental research, the in-house research on which the firm's investment decisions rest. Developers were building investment tools with Claude Code. The pairing is therefore Claude and Claude Cowork for the people doing research, and Claude Code for the people building tools.